**Compaction's special status in logging**

Compaction holds a unique position for integrations that use preserved thinking in the Claude API, on models such as Opus 5.5+ and Claude Mythos 5.1. The prefix, meaning the conversation content already sent ahead of a thinking block, is otherwise left unchanged between requests. Compaction is the single sanctioned boundary at which it legitimately changes, and the integration's logs should name it that way.